A small game studio has three scripts guarding what Claude Code does in its repository, and lead programmer Amara plans to swap all of them for written-out rules in one afternoon.

The hook migration guide in Anthropic's plugin-dev toolkit (anthropics/claude-plugins-official) advises against that. Its first tip is "Start with one hook: Don't migrate everything at once." Its second is to test thoroughly and verify that the prompt hook catches what the command hook caught. A command hook runs a script, and a prompt hook gives natural language criteria to an LLM.

So Amara picks one script, say the one that rejects commands containing `rm -rf`, and replaces only that. She confirms the new prompt hook still denies `rm -rf`. The guide's checklist also calls for testing edge cases the old hook missed, such as `rm -fr` or `rm -r -f`.